# Reading the Usage tab of a published Claude directory plugin

Once a plugin is published in the Claude directory, its page in the developer portal includes a **Usage** tab. The portal is open to the people who can submit to the directory. The tab answers three questions: how many accounts install and use the plugin, which version those accounts run, and whether the plugin loads and its MCP servers respond without errors.

The figures fall into five groups.

| Group | What it reports |
|---|---|
| **Reach** | Installs, active accounts, and retention; installs are split by surface and by origin, such as the **Discover** tab |
| **Versions** | The share of accounts on each version |
| **Components** | How often each skill, command, agent, hook, and MCP server is used |
| **Quality** | Load errors by Claude Code version; tool calls, error rate, and latency for each MCP server |
| **Directory funnel** | Listing views, install clicks, and installs |

A developer selects the period to view, which can be up to 90 days, and can export the figures as CSV.

Two properties of the data affect how it should be read. First, it is not a live feed: the figures are computed once a day in UTC, and the tab displays the date the data runs through. Second, a plugin with no recorded usage yet still displays numbers, but they are samples. In that state the tab carries the label **Preview**, and it keeps that label until usage is recorded for the plugin.